**Self-test: five statements about the Anthropic C# SDK, true or false**

Decide on each statement about calling the Claude API from C#, then read the answer.

**1. A new system instruction partway through a conversation should replace the top-level `System` value.**
False. `System` remains as it was. The instruction is added to `Messages` as a `SystemMessageParam`, which is called a mid-conversation system message.

**2. A `SystemMessageParam` may be placed directly after an assistant turn.**
False. The entry before it is a user message. It can then end the list, or an assistant turn can follow it. This order is valid:

```csharp
messages.Add(new UserMessageParam { Content = "Summarize the next chapter." });
messages.Add(new SystemMessageParam { Content = "From now on, answer in bullet points." });
```

**3. The beta path has its own type for that message.**
True. Beta code uses `BetaSystemMessageParam` where non-beta code uses `SystemMessageParam`.

**4. Either `new AnthropicClient { ExtraHeaders = ... }` or, with an API key, the `ANTHROPIC_WORKSPACE_ID` variable will send the workspace header.**
False on both counts. The initializer is rejected by the compiler, and with an API key the variable results in no header being sent. The `anthropic-workspace-id` header can be supplied through `ClientOptions` in the constructor, or through `WithOptions` on a copy of the client:

```csharp
AnthropicClient client = new(new ClientOptions
{
    ExtraHeaders = new Dictionary<string, string> { ["anthropic-workspace-id"] = "wrkspc_..." },
});
```

**5. The request id of a call can be read from the raw HTTP response.**
True. A call made as `using var response = await client.WithRawResponse.Messages.Create(...)` returns an object whose `RequestID` property holds it.